**Reacting to a payment problem reported as 402**

An application that alerts its owner when the Claude API returns 402, the status for billing or payment issues, has no 402 class to catch. The approach is to catch the wider class and compare the number. PHP code reads `status` on `APIStatusException`, Ruby code reads `status` on `APIStatusError`, and Java code calls `statusCode()` on `AnthropicServiceException`. For Rust, any status lacking an `ApiErrorKind` variant is identified through `error.status()`. The same method works for every other status without its own type.

```java
try {
    // Claude API call
} catch (AnthropicServiceException e) {
    if (e.statusCode() == 402) {
        // alert the account owner
    }
}
```